For work stopped at `budget_reached`, the pause point at a session's spend cap in Claude Managed Agents (beta `managed-agents-2026-04-01`), an accepted budget update is what resumes it. The new `max_list_cost` must exceed the list cost already consumed. This request moves the cap to `"4000"` cents, or $40.00:

```bash
curl -X POST https://api.anthropic.com/v1/sessions/$SESSION_ID \
  -H "Content-Type: application/json" \
  -H "x-api-key: $ANTHROPIC_API_KEY" \
  -H "anthropic-version: 2026-10-21" \
  -H "anthropic-beta: managed-agents-2026-04-01" \
  -d '{ "budget": { "type": "limit", "max_list_cost": { "amount": "4000", "currency": "USD" } } }'
```